**`hillclimb`: questions, plan, approval**

`hillclimb`, one of the Claude API skill's commands, searches for a better configuration by running evaluations against candidate changes to the model, the effort level or the prompt. Before anything is spent, it asks four questions, presents a plan and waits for approval. In Anthropic's first tau2-bench retail search, on September 6, 2026, the last question began:

```
One pass over the full set is 114 cases x 1 rep on claude-opus-5, roughly 22 minutes.
```

That plan left the user simulator, grader, caching, temperature and tasks unchanged.